**How can I prove that my Claude API requests are landing in the workspace I intended?**

Read the response headers. After you create one workspace for end customers eligible for zero data retention (ZDR) and another with 30-day retention for ineligible ones, send a single request through each on the Claude API. Compare the `anthropic-workspace-id` response header with the ID of the workspace you meant to use; the two should match. If ZDR access to the models that your Platform Zero Data Retention terms cover isn't on yet, run this routing test with a model that doesn't require data retention.